**The `events` array of `POST /v1/sessions/$SESSION_ID/events`**

The `events` array is the top-level field in the body of `POST /v1/sessions/$SESSION_ID/events`, the endpoint through which a client sends input to a Claude Managed Agents session (beta, `managed-agents-2026-04-01`). Each object in the array has a `type`. Client-sent types include `user.message` for user text, `user.custom_tool_result` for the output of a custom tool that the client ran, and `user.tool_confirmation` for an allow-or-deny answer to a paused tool call.

```json
{
  "events": [
    { "type": "user.tool_confirmation", "tool_use_id": "sevt_abc123", "result": "deny" }
  ]
}
```